Analyst and specialist hours are being spent differently, and work is getting done with a different level of efficiency, at financial firms adopting AI in front-office or back-office workloads. Those firms report the shifts as meaningful. The claim comes from Anthropic's guide "Claude for the financial industry," which says Claude is changing the way teams operate in investment banking, wealth management and insurance.